**Annotated timeline: a two-pass outcome in Claude Managed Agents**

A logistics team asks an agent in Claude Managed Agents (beta) to produce a shipping-cost spreadsheet. They send a `user.define_outcome` event, which states the task and supplies a rubric. A separate grader, running in its own context window, then scores each iteration of the agent's work against that rubric. The lines below are the grader's events from the run, with unrelated events removed.

```
span.outcome_evaluation_start     iteration=0
span.outcome_evaluation_ongoing
span.outcome_evaluation_end       iteration=0  result=needs_revision
span.outcome_evaluation_start     iteration=1
span.outcome_evaluation_ongoing
span.outcome_evaluation_end       iteration=1  result=satisfied
```

*Where the lines came from.* No dedicated grading feed exists to subscribe to. These events travel on the session's standard event stream, mixed in with the `agent.*` and `session.*` events, and both `sessions.events.stream` and `sessions.events.list` return them.

*Lines 1 to 3.* One grading pass always reads in this order. The `start` event marks the grader beginning to score an iteration, `ongoing` is a heartbeat sent while it works, and `end` reports that scoring of that iteration is finished. The `start` payload includes `outcome_id` and `iteration`, and `iteration` counts from zero. The first pass closed with `needs_revision`, so the agent began another iteration.

*Lines 4 to 6.* The second pass is numbered 1. Its result, `satisfied`, is terminal for this outcome, and the session moves to `idle`.

Had the first spreadsheet met every criterion, the timeline would have stopped at line 3, with an `end` event showing `"iteration": 0` and `"result": "satisfied"`.